Amara works in a large repository where several folders have their own notes for Claude Code, and she also keeps a personal notes file. She wants to know how Claude will track them down when saving a session's lessons.

The second step of `/revise-claude-md`, a command in the claude-md-management plugin from Anthropic's claude-plugins-official repository, supplies this shell command:

```bash
find . -name "CLAUDE.md" -o -name ".claude.local.md" 2>/dev/null | head -20
```

It searches from the current directory downward for files named either `CLAUDE.md` or `.claude.local.md`. The `2>/dev/null` part discards error messages, and `head -20` keeps the first 20 results. Both names are searched because Claude must next decide where each addition belongs: `CLAUDE.md` is shared with the team through git, while `.claude.local.md` is personal and gitignored.